A developer who needs audio, video or transcript data from a live Zoom meeting, webinar or Video SDK session works through a fixed order of steps. A webhook arrives, the app shakes hands with a signaling WebSocket and then a media WebSocket, it sends Client Ready, it receives media while answering heartbeats, and it cleans up at the end. That sequence is laid out in "RTMS Lifecycle Flow", a document in the partner-built Zoom plugin for Claude, kept in the anthropics/knowledge-work-plugins repository on GitHub.